**Q: I hooked up a Slack MCP a week after setting up product-legal. Do I really have to sit through the whole interview again for the plugin to see it?**

You don't. The `product-legal` plugin in anthropics/claude-for-legal has a flag for this case:

```
/product-legal:cold-start-interview --check-integrations
```

That command re-runs the availability check for the launch tracker, document storage and Slack. It then updates the `## Available integrations` section of the plugin's config file, `~/.claude/plugins/config/claude-for-legal/product-legal/CLAUDE.md`. No re-interview takes place. Use it whenever you connect or disconnect an MCP and want the plugin to notice without rerunning the full setup.